When skills, commands, agents and hooks are gathered into one collection that a Claude Code user can install, the result is called a plugin. The command that installs one is `/plugin install`. This definition opens `plugins-reference.md`, a reference file of the claude-automation-recommender skill, which belongs to the claude-code-setup plugin in the anthropics/claude-plugins-official repository on GitHub.